Reading raw edits tells a freelance designer little about how a page will look. She maintains a client's documentation on Mintlify and would prefer to see the rendered page change while Claude is working on it.

The Mintlify plugin for Claude, listed in the plugin marketplace on claude.com, supports live editing sessions for this purpose. A session starts with a particular prompt:

```
check out my Mintlify project
```

Two things follow, according to the plugin's listing. Claude authenticates, and it opens a preview in which the user can watch changes render in real time. The designer would send that prompt first, then ask for the edits she wants and follow the result in the preview. Other Mintlify tasks need only an ordinary request, since the plugin's skill activates automatically; this prompt is the one the listing gives for beginning live editing.